# Task lifecycle hooks in Claude Code: `TaskCreated` and `TaskCompleted`

A hook in Claude Code is a handler you define, such as a shell command or an HTTP endpoint, that runs automatically when a particular event happens. Two events bracket the life of a task.

`TaskCreated` sits at the start. It runs while a task is being created through the `TaskCreate` tool. That timing suits rules about what may enter the task list: a naming convention, a requirement that tasks carry a description, or a ban on certain tasks.

`TaskCompleted` sits at the end and runs while a task is being marked as completed. It is the place for completion criteria, for example passing tests or lint checks that must hold before the task can close. It has two triggers:

1. Any agent explicitly marks a task as completed with the `TaskUpdate` tool.
2. A teammate in an agent team finishes its turn while it still has in-progress tasks.

Many hook events accept a matcher, a filter that limits which occurrences run the handler. These two events support none, so the handler runs on every occurrence.

Both events describe the task with the same fields, which arrive alongside the common input fields that hooks receive:

| Field | Meaning | Always sent? |
| :- | :- | :- |
| `task_id` | Identifier of the task | Yes |
| `task_subject` | Title of the task | Yes |
| `task_description` | Detailed description | May be absent |
| `teammate_name` | Teammate creating or completing the task | May be absent |

A command hook reads this JSON from stdin, and an HTTP hook receives it as the POST request body.